An internal engineering help desk runs as a Python service, and the first question after each deploy is slow to start because of a long system prompt. The team wants a startup step that gets the prompt ready.

Cache pre-warming fits: it writes the prompt into Claude's prompt cache before real requests arrive. With the Anthropic Python SDK and `claude-opus-5-6`, the call sets `max_tokens=0`, marks the system block with `cache_control`, and sends a placeholder message. It returns `stop_reason` `"max_tokens"` and empty `content`, since nothing is generated.

```python
client = anthropic.Anthropic()

prewarm = client.messages.create(
    model="claude-opus-5-6",
    max_tokens=0,
    system=[
        {
            "type": "text",
            "text": "You are an expert software engineer...",
            "cache_control": {"type": "ephemeral"},
        }
    ],
    messages=[{"role": "user", "content": "warmup"}],
)
print(prewarm.stop_reason)  # "max_tokens"
print(prewarm.content)  # []
```